Adaptive thinking on Claude Opus 5.5 is always on and cannot be turned off. As a result, the effort parameter (`output_config.effort` in the Messages API) is the primary control over how much the model reasons and what a request costs. A request to Claude Opus 5.5 carrying the following setting returns a 400 error, no matter which effort level it uses:

```
thinking: {"type": "disabled"}
```